Creating a Workload Identity Federation rule from the MCP tunnels create-tunnel modal produces a rule fixed to `workspace:manage_tunnels`. This is one case of a product locking the authorization on rules made through its own flow. The default is otherwise `workspace:developer`, whose access on Claude Platform equals that of a workspace API key. Both values belong to the federation rule's `scope` setting, the OAuth scope granted on the Anthropic access token that the rule mints.